A finance analyst at a travel company, Kenji, has to estimate how the AI bill will change if engineering replaces one assistant with several cooperating ones doing the same job. Anthropic's article of January 23, 2026, "Building multi-agent systems: When and how to use them," offers a range from Anthropic's own testing: multi-agent implementations typically used 3-10x more tokens than single-agent approaches for equivalent tasks. The article traces the overhead to three causes. Context is duplicated across agents, agents send coordination messages to each other, and results are summarized for handoffs. Kenji can take the single agent's current token count, multiply it by 3 and by 10 for low and high cases, and label the result as a typical range from Anthropic's testing.